**`AnthropicBadRequestException` through `AnthropicRateLimitException`**

These six classes in the Anthropic C# SDK each represent one client-error (4xx) status returned by the Claude API:

- `AnthropicBadRequestException`: 400
- `AnthropicUnauthorizedException`: 401
- `AnthropicForbiddenException`: 403
- `AnthropicNotFoundException`: 404
- `AnthropicUnprocessableEntityException`: 422
- `AnthropicRateLimitException`: 429

All six also inherit from `Anthropic4xxException`. A handler that mixes specific classes with that shared parent should list the specific ones first, following the most-specific-first order.